Last quarter's maintenance window at a dental supply wholesaler ended early because nobody with admin rights was awake. This time the engineer who looks after Claude's link to the order system wants a checklist beforehand.

Whichever procedure applies, replacing the certificate authority (CA) of a Claude Enterprise MCP tunnel needs four things:

- **Tools and access:** a terminal with OpenSSL 3 and access to each install.
- **Chart coordinates:** for `helm upgrade`, the chart version and digest from your records, or a recovered digest.
- **A person:** an Owner, meaning Owner or Primary Owner, who opens the tunnel's page from **Organization settings > Tunnels** in claude.ai.
- **Capacity:** room for one more CA, because a tunnel is limited to two CAs.

The Owner can check capacity ahead of the window under **Certificates**. Two entries that aren't revoked, expired ones included, mean that there may be room to make first.